**`inferenceCredentialHelper` as a replacement for a refused file**

`inferenceCredentialHelper` configures a helper executable that prints a token, which Claude Desktop on 3P sends as the bearer token on each inference request to Google Cloud's Agent Platform (formerly Vertex AI). It can be set in place of a Google credentials file that version 18.57950.2 or later refuses because `token_url` or `service_account_impersonation_url` names the organization's own host. Where `inferenceCredentialKind` is set, it must be changed to `helper-script`. The other option is listing the host in `CLAUDE_CODE_GOOGLE_CREDENTIAL_HOSTS`.